**Immediate or advance notice? Reading four Claude Platform announcements**

An entry in the Claude Platform release notes can report something that already took effect or can warn about something to come. Telling the two apart decides how urgently a team must respond. Four entries from late 2025 illustrate the difference.

*Already in effect: a retirement.* On October 28, 2025, Anthropic retired the Claude Sonnet 3.5 models. From that day, all requests to them returned an error. The warning had come earlier, when their deprecation was announced on August 13, 2025.

*Advance notice: a deprecation.* The same October 28 entry announced the deprecation of Claude Sonnet 3.7. The statement about requests failing concerned the retired Sonnet 3.5 models, and a reader who blurs the two model names misjudges which code broke that day.

*Advance notice with a date: the console address.* On September 16, 2025, Anthropic Console was renamed Claude Console and given the address platform.claude.com. The announcement said that the console would be reachable at both platform.claude.com and console.anthropic.com until January 12, 2026, and that the old address would redirect automatically afterward. Teams had close to four months in which both URLs worked.

*In effect, with a redirect promised: the documentation site.* A new documentation platform went live at platform.claude.com/docs on November 19, 2025. It placed the docs side by side with the Claude Console to give developers a unified experience, and the previous site, docs.claude.com, was set to redirect to the new location.

Of the four, the Sonnet 3.5 retirement is the entry that reported API requests failing. The console and documentation moves changed where people browse, with redirects covering the older addresses.